A dance school has two internal MCP servers: a class-roster server behind a staff login and a quick prototype that answers anyone. The developer would like Claude Enterprise to use both, and the login system also lives on the private network.

An MCP tunnel on Docker Compose reaches internal servers through routes, which are named entries in the proxy and tunnel client configs. Route only to MCP servers that require OAuth. The roster server qualifies if its login is OAuth, and the open prototype stays off the list until it requires OAuth too.

One other destination is allowed: the servers' authorization server, if sign-in needs it. It needs a route when it's inside your network or when its source-IP allowlist blocks Anthropic. The school's login system is internal, so it gets a route for OAuth sign-in through the tunnel.